The pattern called the Streaming Manual Loop covers agentic loops that stream in the Anthropic TypeScript SDK for the Claude API. An agentic loop is code that calls Claude repeatedly and handles its tool use between calls. This pattern combines that tool-use loop with two methods: `stream()`, which delivers the response incrementally, and `finalMessage()`, which returns the complete `Anthropic.Message` object even though the response was streamed.

```typescript
const stream = client.messages.stream({
  model: "claude-opus-5-6",
  max_tokens: 64000,
  messages: [{ role: "user", content: "Plan my trip" }],
});
const message = await stream.finalMessage(); // used by the tool-use loop
```